Say the baseline run of an eval gives a Claude API prompt a mean of 55% on train cases and 85% on held-out cases, a gap wider than the eval's noise. No hillclimb (round-by-round improvement against the eval) should start on that division; draw it again ahead of round 1. Had the two means matched within noise, the division could stand. This comparison is the baseline check that a train/test split covers a single population.